Two queues exist at a bakery-supply distributor whose order assistant uses Claude: decisions that need a second reviewer, and problems that need an owner. The developer wants security sign-offs routed to the right one automatically.

Claude Platform's sample Security posture rules give one query per queue, run on stored Compliance API Activity Feed activities. The first fires when someone accepts the risk of not meeting a security control, so that a second person can review the decision:

```sql
type == "org_security_control_attestation_updated"
AND status == "accepted_risk"
AND actor.type != "system_actor"
```

The second fires when someone attests to a control as Failed, so that someone follows up on it:

```sql
type == "org_security_control_attestation_updated"
AND status == "control_failed"
AND actor.type != "system_actor"
```

Only `status` differs. Both exclude `system_actor`, since automatic changes keep the `status`. The queries follow no particular query language and omit the time range.